A 300-page PDF is within the page count that one Claude API request allows, which is up to 600 images or PDF pages, unless the model has a 200k-token context window. On those models the maximum is 100, so the same file has too many pages for one request. Even a request with tokens to spare can run into another ceiling when it holds many images or large documents: the request size limits.